**Examples say to set `default_config.enabled` to false, but I'm in C#. What's it called there?**

It's `DefaultConfig.Enabled`, and Go spells it the same way. In Claude Managed Agents (beta), setting it to `false` on an `mcp_toolset` turns a Model Context Protocol (MCP) server's tools off by default so that you can enable specific ones.

C# and Go capitalize the related fields too: `DefaultConfig`, `PermissionPolicy`, `Configs`, `Enabled`, `Name`, `Type` and `Tools` stand for `default_config`, `permission_policy`, `configs`, `enabled`, `name`, `type` and `tools`. Java and PHP use camelCase for the two-word fields, `defaultConfig` and `permissionPolicy`, so the same setting reads `defaultConfig.enabled` in those SDKs.